**Environment metadata edits are reduced to two key counts**

After an environment's metadata changes, the Claude Compliance API activity feed keeps just two numbers about it: how many metadata keys existed beforehand and how many exist afterward. An edit that took the metadata from five keys to four would read `previous_num_keys` 5 and `current_num_keys` 4. The object carrying those fields is `Metadata`, identified by `type` `metadata` among the `updates` of an `environment_updated` activity.